While following a guide in the Claude Cookbooks, freelance developer Kwame spots a misspelled word, and he also thinks of an example he wishes existed. He wonders whether outsiders can help with Anthropic's collection of code and guides for building with Claude. They can. The README of anthropics/claude-cookbooks says the project thrives on contributions from the developer community and names four kinds it values: submitting an idea, fixing a typo, adding a new guide, or improving an existing one. It asks for one step first. Contributors should review the existing issues and pull requests before contributing, so that effort is not duplicated. Kwame checks whether someone has already reported the typo or proposed his example. Ideas for new examples or guides belong on the issues page, so that is where he posts his suggestion.